`parsed_output` holds the deserialized value after a structured outputs call in the Claude Rust SDK. It is filled by `client.messages().parse::<T>(params).await?`, where `T` derives `serde::Deserialize` and `schemars::JsonSchema`. Before sending the request to the Claude API, the SDK transforms the schema of `T` and supplies it as `output_config.format`.

```rust
#[derive(Debug, Deserialize, JsonSchema)]
struct Review {
    product: String,
    positive: bool,
}

// client is a Client; params is built with MessageCreateParams::builder()
let response = client.messages().parse::<Review>(params).await?;
println!("{:?}", response.parsed_output?);
```